A bootstrapped founder watching every dollar heard about Anthropic's extra day for independent builders. She wanted to know what a ticket cost and whether she could simply register.

In-person attendance at Code with Claude: Extended San Francisco, on May 7, 2026, was free. Entry was still restricted, because space was limited. Given the demand for in-person attendance at Code with Claude, Anthropic made its invitations to the Extended day to existing applicants, meaning people who had already applied for Code with Claude. Cost was therefore no obstacle for the founder; what mattered was whether she was among the existing applicants, since that was the group Anthropic invited.